**Which tools come with the Adspirer Retail Media Ads plugin?**

The Adspirer Retail Media Ads plugin on the Claude marketplace, a retail media agent for Amazon Ads and Walmart Connect, provides eight tools:

- `activate_ad_accounts`
- `amazon_ads_read`
- `amazon_ads_write`
- `get_connections_status`
- `get_tool_schema`
- `get_usage_status`
- `walmart_ads_read`
- `walmart_ads_write`

Four of the eight carry a platform in their names: a read and write pair for Amazon (`amazon_ads_read` and `amazon_ads_write`) and a matching pair for Walmart (`walmart_ads_read` and `walmart_ads_write`). The other four, `activate_ad_accounts`, `get_connections_status`, `get_tool_schema` and `get_usage_status`, name no platform.